# Choosing a Cloud Backend in the Anthropic Java SDK

The Anthropic Java SDK reaches cloud platforms through `Backend` implementations, which are platform-specific classes shipped in separate dependencies. Whichever one you pick, add its artifact next to the base `anthropic-java` dependency, keep both at the same version, and hand the backend to `.backend()` on `AnthropicOkHttpClient.builder()`. Two cloud vendors offer more than one option, so the choice needs care.

**If you use Claude Models on Google Cloud,** find out who manages the offering.

- *Google managed:* add `com.anthropic:anthropic-java-vertex` and create a `VertexBackend` through `builder()` or `fromEnv()`. The `fromEnv()` route reads `CLOUD_ML_REGION` and `ANTHROPIC_VERTEX_PROJECT_ID` and authenticates with Application Default Credentials.
- *Anthropic managed:* add `com.anthropic:anthropic-java-google-cloud` and create a `GoogleCloudBackend`, which is in beta. Its `fromEnv()` reads `ANTHROPIC_GOOGLE_CLOUD_WORKSPACE_ID`, `ANTHROPIC_GOOGLE_CLOUD_PROJECT`, and Google Application Default Credentials. A `builder()` is available too.

**If you use AWS,** decide between Amazon Bedrock and Claude Platform on AWS.

- *Amazon Bedrock:* add `com.anthropic:anthropic-java-bedrock`, then choose by endpoint. `BedrockMantleBackend` targets `bedrock-mantle`, while `BedrockBackend` targets the `InvokeModel` API on `bedrock-runtime`. Each class offers `fromEnv()` and `builder()`.
- *Claude Platform on AWS:* add `com.anthropic:anthropic-java-aws` and use `AwsBackend`, available in beta. `AwsBackend.fromEnv()` takes `ANTHROPIC_AWS_WORKSPACE_ID` and relies on the AWS default region/credential chain, and `AwsBackend.builder()` is the alternative.

**If you use Microsoft Foundry,** there is one class. Add `com.anthropic:anthropic-java-foundry` and call `FoundryBackend.fromEnv()` or `FoundryBackend.builder()`.

Of these backends, the two in beta are `GoogleCloudBackend` and `AwsBackend`, and the `fromEnv()` method of each reads a workspace ID variable.